**Does a retry skip request validation?**

*A developer who suspects a shortcut exists:* The first Claude model already accepted my parameters before it refused. When my code resends to a different model, surely those settings count as approved?

*Answer:* They don't. In a retry you write yourself, the second model validates the request as usual, just as it would any other request addressed to it. Whatever the first model accepted has no bearing, so the settings have to fit the model now receiving the request. If you fall back from `claude-haiku-5-5` to `claude-sonnet-5-5` after `stop_reason: "refusal"`, make sure the request is valid for Claude Sonnet 5.5. Claude Platform's refusals and fallback guidance lists what to check under "Settings to change in your own retry".